**Answering a waiting thread when the budget is spent**

A thread that asked your application for something can still receive its answer after the shared session budget has paused a sibling thread. Claude Managed Agents (beta) treats the reply as settling existing work, so the cap lets it through; events of this kind include `user.tool_confirmation`, `user.tool_result` and `user.custom_tool_result`. The unanswered request also decides what the multiagent session as a whole reports. With one thread paused at `budget_reached` and another awaiting a response, the session-level value is `requires_action`.